# Questions and answers: MCP client spans in Claude Managed Agents traces

**What produces a span called `initialize` or `tools/list`?**
The Claude API does. Whenever it sends a request or notification to an MCP (Model Context Protocol) server, through the Managed Agents MCP connector or the Messages API's MCP connector, it emits an OpenTelemetry span of kind `CLIENT` named after the MCP method. Tool calls are named `tools/call <tool>`.

**Where does a tool call appear in the trace?**
Under the `anthropic.mcp_tool_use` span for that tool use. Messages about the call, such as a cancellation, have the same parent.

**Why do other messages have different parents within one session?**
On Managed Agents, timing decides:

- Before the session's first event, the parent is `anthropic.sessions.create`.
- While a turn is starting, the span shares the parent of that turn's span, if there is one.
- During a turn, the parent is `anthropic.session.turn`.
- At any other time, there is no parent.

**Is the Messages API simpler?**
Yes. Every message that isn't a `tools/call` request or about one goes under the request's `anthropic.messages.create` span.

**Why is there nothing below an MCP client span?**
The API creates no children for it. Your MCP server can add spans of its own.

**The server rejected `server/discover`, yet the span isn't marked `ERROR`. Is that a bug?**
No. When the API follows a `server/discover` request by connecting with `initialize` instead, the `server/discover` span's status stays unset, whether or not the server sent back an error.